Once a supplier offers a different item or ships only part of an order, the original order quantity no longer describes how long inventory will last. The owner needs to know the size of the gap and whether the stockout date moves. Claude works this out by recalculating days of cover from the goods actually on the way and reporting both points, as directed by the inventory-planner skill in Anthropic's Small Business plugin.